**Our eval command runs a runner script, a grader and two helper modules. Do the helpers need registering with `/claude-api hillclimb`, or only the first two?**

Register all four. The harness paths cover the runner script, the grader and any file the eval command executes, recorded as repo-relative paths in `_state.json.harness_paths`. If any listed file has changed since you last ran the runner with `--approve-harness`, the runner refuses to start, so an unreviewed edit can't alter the eval unnoticed.

Leaving the helpers out creates a blind spot, because the check sees changes only in the files it digests. For the same reason, treat it as a change detector. The boundary itself is the session allowlist for the runner command.